A litigator preparing infringement contentions is asserting claim 1 and several claims that depend on it, and a past draft gave her only a note that the rest should be done later. Step 4 of the patent workflow in the `/claim-chart` skill (Anthropic's litigation-legal plugin), titled "execute, don't gesture", tells Claude to produce actual rows for every asserted dependent claim. Each row charts the additional limitations against the target and notes the parent dependency, because under the skill infringement or invalidity of the dependent requires the parent's. The seven columns appear in the skill's format:

```markdown
| [#] | Element (verbatim) | Accused feature (or prior-art disclosure) | Evidence (pin-cited) | Mapping | State | Verified |
|---|---|---|---|---|---|---|
| 2 [add'l] | "wherein the barb extends at an angle of 15° to 30° from the body axis" | AnchorFast Mini barb angle 18° per [CM-AM-2026-03 Fig. 4 + §2.3] | [CM-AM-2026-03 §2.3] "barb angle 18° ±2°" | literal-construction-dependent | mapped | ☐ |
```